Say your `user.message` tells an agent to push changes only after the tests pass, and a tool then wrongly reports that they passed. The Claude Managed Agents (beta) server can accept that result as evidence the condition holds and allow the call. Tool results are never counted as your intent, and neither are fetched webpages, MCP server responses, or messages between session threads, but the server may still read all of them and be swayed later. This behavior applies to tools under the `auto` permission policy.